Splitting Files API uploads across several workspaces does not always restrict who can reach them. On one platform, permission is granted through an IAM role that covers all the workspaces in a project, so a principal holding the role isn't confined to any one of them, whether for reading, using or managing resources. This is the behavior of Claude Models on Google Cloud (Anthropic managed), where the role's reach is the whole Google Cloud project.